**Closest thing in Slack to running Claude Code on my own credentials?**

A one-to-one direct message with Claude Tag, Anthropic's hosted Slack app. The DM runs on your own claude.ai account and uses the connectors you added to that account. It does not use the connections an admin set for a channel, so a service available only through a channel connection isn't reached that way from the DM. A channel is the opposite arrangement by default: Claude acts with admin-provisioned service accounts. The DM matches Claude Code on credentials, but the session still runs in a sandbox, so it can't read your machine, and your local settings don't load.